**5-minute or 1-hour cache TTL on the Claude API: what's the rule?**

Look at the start-to-start gap: the time from the beginning of one request to the beginning of the next request that shares the same cached prompt prefix. That number picks the TTL (time to live) for prompt caching:

| Start-to-start gap | Choice |
|---|---|
| Under 5 minutes | 5-minute TTL, the default |
| 5-60 minutes | 1-hour TTL, set with `"ttl": "1h"` in `cache_control` |
| Over an hour | Neither TTL helps directly |

One exception affects the middle row. On Claude Fable 5.2, Claude Fable 5.1, Claude Mythos 5.2 and Claude Mythos 5.1, staying on the 5-minute TTL and sending `max_tokens: 0` keep-alive requests usually costs less than the 1-hour TTL.